What should a bakery owner be shown before an automation emails her wholesale customers on her behalf? The build-agent skill's gotchas file in Anthropic's Small Business plugin counts a vague approval gate, meaning a pause that asks for her go-ahead without details, as a failure. Its bad example reads:

```
I've prepared the emails. Ready to proceed?
```

That question asks the owner to approve something invisible, and the first time it goes wrong, every gate in the plugin loses credibility. A good gate states four things: the count, the recipients, the amounts and the account it sends from. For the baker, that means learning how many emails there are, who gets them, what sums they mention and which address they leave from before she says yes. In the file's words, "Consent needs to be informed to be worth anything."